A week after a teammate signed off on a security setting, an engineer at a garden-supply retailer finds the record with a manual query, yet the log system lacks it. The regular poller looks back only 4 hours, and this record turned up later than that.

Security posture activities in the Claude Platform Compliance API Activity Feed call for a second, wider pass. Once a day, the integration runs the same paginated read loop with a look-back of 15 days:

```text
query = activity_types[]=org_security_control_attestation_updated
      & created_at.gte={now - 15 days}
      & order=asc
      & limit=5000
```

This daily re-read also reads an activity that becomes queryable as much as 14 days after its `created_at`. Activities whose `id` is already stored are dropped, as in the frequent runs. Whenever a daily re-read completes, the integration records the time at which it started. Only completed re-reads have their start time recorded.